**Q: I'm following an old tutorial that asks Claude one question with `prompt=f"{HUMAN_PROMPT} Why is the sky blue?{AI_PROMPT}"`. How is that written with the `anthropic` Python SDK 1.x?**

That tutorial uses Text Completions, which 1.x removed. Put the question into a single `user` message and call the Messages API:

```python
message = client.messages.create(
    model="claude-opus-5-6",
    max_tokens=256,
    messages=[{"role": "user", "content": "Why is the sky blue?"}],
)
```

Delete the line `from anthropic import AI_PROMPT, HUMAN_PROMPT` too, since both constants are gone and the `role` field now marks the speaker. Check the tutorial's model name as well: completions-era code usually pins a retired model (`claude-2.x`, `claude-instant-*`), which returns a 404 on any SDK version.